**Will Claude ask before uploading a file in Auto mode?**

*I assumed any file upload always triggers a prompt in Claude Desktop on third-party (3P), whichever permission mode the Code session uses. Right?*

No. In **Auto mode** and in bypass permissions mode, most uploads from the session's folders to a page in the built-in browser happen with no approval from the user. A file from outside those folders is treated differently in these two modes: the user has to approve the upload, unless the safety classifier has reviewed and allowed it. So even an outside file doesn't always produce a prompt. Uploading is a feature of local Code sessions in Claude Desktop 19.39161.0 or later, and it might not be available in organizations that use the Enterprise Admin Console.